**Settings > Usage on an LLM gateway**

**Settings > Usage** is where Claude Desktop users on an LLM gateway see their own limits. It shows the share used, the reset time, and the spend. Users also get a notice above the message box when they come close to a limit. The gateway has to supply the limits, and Claude Desktop doesn't request them when users authenticate with a static API key or the `x-api-key` auth scheme.